Many resources on Claude Platform on AWS split listing and reading into a `List` action and a `Get` action, but compliance review cases do not. A reviewer who browses `GET /v1/compliance/review/cases` and then opens `GET /v1/compliance/review/cases/{id}` needs a single AWS IAM action for both steps, `RevealAccountComplianceReviewCases`. Sending an answer is another matter: `POST /v1/compliance/review/cases/{id}/respond` requires `RespondToAccountComplianceReviewCase`.